**The `disableRemotePreviewScripts` setting**

`disableRemotePreviewScripts`, set to `true` on the device, prevents HTML previews in Claude Desktop SSH remote sessions from running the scripts contained in the previewed file. It matters because Claude Desktop 19.56994.0 and later open most HTML files as a preview by default, which runs a page's scripts the moment the user opens it. The key is added to Claude Code managed settings, and new settings there can replace Claude Desktop's policy, including the sandbox.

```json
{ "disableRemotePreviewScripts": true }
```